Cancel a Dream (`POST /v1/dreams/{dream_id}/cancel`) in the Claude API's research-preview Dreams API handles dreams that have already ended according to their status. A dream, meaning an asynchronous job that reorganizes a memory store, is returned unchanged when it is already `canceled`. When its status is `completed` or `failed`, the request returns a 400 error instead.